Lena builds internal dashboards and wants a tile for each machine running her company's Claude Code sessions, showing its identity, its load, and how recently it checked in. She was about to parse log files.

The runner in a Claude Code self-hosted environment, a public beta on Team and Enterprise plans, already reports this. The runner executes Claude Code cloud sessions on the company's hosts, and `GET /healthz` on its health port returns a JSON description of current state:

```json
{
  "status": "ok",
  "runner_id": "ccrunner_...",
  "active_sessions": 2,
  "connected": true,
  "last_error": null,
  "last_poll_at": "2026-03-31T18:04:11.220Z",
  "last_poll_age_ms": 842
}
```

Lena can label tiles with `runner_id`, show load from `active_sessions`, and show freshness from `last_poll_at` and `last_poll_age_ms`. The `connected` and `last_error` fields need Claude Code v2.1.347 or later.